Server log lines that can identify people may begin arriving at your OpenTelemetry collector after self-hosted Claude Managed Agents goes from 0.18.0 to 0.20.0. This happens when a variable that the older release disregarded is set to `otlp`, because the newer release acts on it. The variable is `OTEL_LOGS_EXPORTER`. Leave it set only if exporting the server's log is something you intend, and remove it from the new release's configuration in every other case.